"Deterministic, or with measured variance" is the standard that a grader should meet in an eval for a Claude API application. The test is simple: give the grader, the function that scores outputs, the same output two times and compare the results. A changed result shows that the grader contributes variance of its own, layered on top of the model's variance. In that case the developer measures the grader's variance and includes it in the report.